**Checking that an eval batch came back complete**

A Batch API run can return fewer Claude answers than the number of requests submitted. If a batch is still unfinished after 24 hours, it expires, and any request that expired isn't billed and yields no answer. So before computing an eval score, look at the tally of how the batch's requests ended and confirm that nothing is missing. That tally is the batch's `request_counts`.